`href` is a string field on every chat object that the Claude Compliance API returns from `GET /v1/compliance/apps/chats`, the List chats endpoint. It contains the URL for viewing that chat in claude.ai. A typical value looks like `https://claude.ai/chat/abcdef01-2345-6789-abcd-ef0123456789`, and it appears alongside metadata such as the chat's `id` and `name`.